**`claudeCode.archiveInactiveSessions`**

`claudeCode.archiveInactiveSessions` tells the Claude Code VS Code extension how many days a session can go without activity before it is archived automatically. The allowed periods are `1`, `2`, `7` and `14`, and the default is `14`. A value of `0` turns automatic archiving off. The setting requires extension v2.1.265 or later.